A market-research startup runs its competitor-monitoring agent as Managed Agents sessions every night. Nobody waits for the output, so the developer pencils in the 50% discount for asynchronous work when drafting next quarter's budget.

That discount comes from batch processing on the Claude API, and batch processing is not available for Managed Agents sessions. The saving has to come out of the forecast for those sessions, even though the work is unattended.

Other jobs can still qualify. If the startup has standalone Claude API calls, such as summarizing stored articles or running evaluations, it can submit those as a batch and get 50% off every token. Such requests must be single-shot, since a batch has no mid-batch tool loop, and their results arrive asynchronously within 24 hours. The Batch Processing documentation gives current mechanics and availability.